**Recovering a tool connection from inside your own app**

Elliot builds a research assistant on the Agent SDK and tests it on a laptop that sleeps often. After one nap, the app reports `MCP server "<name>" connection timed out. Your computer went to sleep or its clock changed while connecting.` His workaround so far is to kill the whole app and start it again.

The Agent SDK has a call that reconnects the MCP server, and its name depends on the language:

* TypeScript: `reconnectMcpServer()`
* Python: `ClaudeSDKClient.reconnect_mcp_server()`

Elliot's app is in Python, so he calls the second one. The computer has to stay awake until the attempt finishes. A successful connection means there is nothing to fix. If the same message comes back although the machine stayed awake and nothing changed its clock, he should report the error.